Fallback credit on Claude Platform on AWS is in beta through the Messages API for eight models: Claude Fable 5.2, Claude Fable 5.1, Claude Fable 5, Claude Opus 5.6, Claude Opus 5.5, Claude Opus 5, Claude Sonnet 5.6, and Claude Sonnet 5.5. The feature lets a retry on another model redeem a refusal's token to avoid paying twice for caching. No Claude Mythos model is on this platform's list.